When a person directs Claude Duet to carry out a task on the web, the product can do the work in a browser hosted by Anthropic. Claude Duet is one of the Claude products able to operate this way, though not every Claude product does. A Claude product completing user-directed tasks through an Anthropic-hosted browser is what Anthropic calls agentic browser use.